**Q: I'm new to the Anthropic Terraform provider. How does it show the skills that a Bedrock agent can use?**

The `anthropic_beta_bedrock_agent` data source, which reads a Managed Agents agent on Amazon Bedrock, has a `skills` list. It describes folders of skills available to the agent, and it does so through two read-only nested attributes. The first, `s3_mount`, describes an S3 folder that is mounted in the sandbox, with the fields `mount_path`, `region` and `s3_uri`. The second, `sandbox_path`, describes a folder by its absolute path, in one field called `path`. Both `skills.s3_mount` and `skills.sandbox_path` are read-only, so they are values you read from the agent that you looked up with the required `agent_id` argument.